An argument with no fields set can look optional, but Go calls that act on a Claude message batch still need it. Whether the code fetches the batch, reads its results or cancels it, a params struct follows the batch ID, and each method has its own struct type. This convention holds for every service method on `client.Messages.Batches` in the Anthropic Go SDK for the Message Batches API.

```go
batch, err := client.Messages.Batches.Get(ctx, id, anthropic.MessageBatchGetParams{})
stream := client.Messages.Batches.ResultsStreaming(ctx, id, anthropic.MessageBatchResultsParams{})
canceled, err := client.Messages.Batches.Cancel(ctx, id, anthropic.MessageBatchCancelParams{})
```